# Pairing session: paging through Safety Notices over HTTP

*Ines and Tomas are adding Safety Notices to a service that calls the Safety Cases API, a beta part of Anthropic's Compliance API. Safety Notices are Anthropic's messages about an organization or its Safety Cases.*

**Tomas:** I copied the Safety Case poller, so I'm sorting notices by `updated_at`.

**Ines:** Notices have neither `updated_at` nor `order_by`. They never change, so creation time is the thing to track. Poll `GET /v1/compliance/review/notices` with `created_at[gte]` and `order=asc`, then store the largest `created_at` you read.

**Tomas:** If they never change, can I insert every result?

**Ines:** Results can repeat. Match them on `id`, a value like `rvn_01Jt5Yw2MnQx8VbK4zRcHd6F`.

**Tomas:** Which fields do I map?

**Ines:** Eight: `type`, which is `compliance_review_notice`, then `id`, `organization_id`, `case_ids`, `kind`, `created_at`, `message` and `respond_by`. `kind` is nested, as in `{"type": "response_requested"}`. A Safety Notice file would lack `type` and `organization_id` and include `schema_version`.

**Tomas:** My loop exits on an empty `data` array.

**Ines:** That exits too soon. A page may be short or even empty while `next_page` still has a value. Send that value back as `page`, and finish only once `next_page` is `null`. Safety Cases follow the same rule.

**Tomas:** I never wrote that loop for cases.

**Ines:** The Python SDK ran it for you:

```python
client = anthropic.Anthropic(api_key=os.environ["ANTHROPIC_ADMIN_KEY"])

cases = client.beta.compliance.review.cases.list(
    updated_at_gte="2026-11-23T18:15:34Z",
    order_by="updated_at",
    order="asc",
    limit=100,
)
for case in cases:
    print(case.id)
```

Iterating over `cases` pulls further pages automatically, which is why `limit` caps a page and not the total. `updated_at_gte` is how the SDK spells `updated_at[gte]`.

**Tomas:** Could tomorrow's run resume from today's `next_page`?

**Ines:** No. It works inside one list result only, and different filters or order get a 400 error.